The Bedrock service role path gives Claude in Amazon Bedrock (`bedrock-mantle`) its most secure, long-lived form of access, and it relies on AWS-managed keys. Setting it up takes two steps. First, an AWS administrator provisions the service role and grants developers the `iam:PassRole` permission on that role's ARN. Second, when a developer calls the API, Amazon Bedrock assumes the role on the developer's behalf. The Amazon Bedrock documentation from AWS explains how to associate the role with requests.